A museum audio-guide tool writes exhibit scripts with Claude Fable 5.2. Its PHP code has a home-made patch: whenever a script is declined, a second function resends the same prompt to another model. The developer would like to delete that function.

Server-side refusal fallbacks, a beta feature of the Claude API, cover this case on providers that support them. In the Anthropic PHP SDK they take two named arguments on `$client->beta->messages->create()`. The `fallbacks` argument is a list of arrays, each with a `model` key, and `betas` carries the header `server-side-fallback-2026-07-01`.

```php
$message = $client->beta->messages->create(
    model: 'claude-fable-5-2',
    maxTokens: 16000,
    messages: [['role' => 'user', 'content' => 'Write a script for the medieval siege exhibit']],
    fallbacks: [['model' => 'claude-opus-4-8']],
    betas: ['server-side-fallback-2026-07-01'],
);
```

The call path changes too: it is the `->beta->messages` call, in place of the plain `$client->messages->create()`.